**Created an allow rule in a Claude Tag Bundle, got an ID back, but nothing changed in the channel I care about. What step could I have skipped?**

Check the attachment first. Domain entries, the rules that allow or block Claude's requests to named hosts, apply in the channels or workspaces that their Bundle is attached to. Attach the Bundle to each channel or workspace where you want the entries to apply.

While you debug, keep the two kinds of ID apart. The Bundle has a `capp_` ID, such as `capp_011CZkZjLP1cWxj5EtMmdgbq`. The ID that you got back belongs to the individual domain entry and starts with `apr_`, such as `apr_01Tk7mWb4XcQ9dF2yLs8Vn3e`. Calls to the Claude Tag API (beta, Claude Enterprise organizations only) use those IDs to identify the Bundle and the entry.